A proposal writer at an IT services company needs to see the federal market from several angles: work that is open, work already won, the pieces passed down to subcontractors, and the larger arrangements that agencies buy through. He does his writing in Claude and wants to know which searches apply.

GovTribe, an integration in the Claude marketplace for searching government procurement and spending data, lists five federal contract tools:

```
Search_Federal_Contract_Opportunities
Search_Federal_Contract_Awards
Search_Federal_Contract_IDVs
Search_Federal_Contract_Sub_Awards
Search_Federal_Contract_Vehicles
```

All five share the prefix `Search_Federal_Contract_`, and the ending names the record type: opportunities, awards, IDVs (indefinite delivery vehicles), sub-awards and vehicles. Going by those names, open work falls under opportunities, won work under awards, subcontracted pieces under sub-awards, and buying arrangements under IDVs and vehicles. He gets them by choosing "Add to Claude" on GovTribe's listing.